**Client Session cleanup in the MCP Python SDK**

The Client Session, part of the MCP Python SDK, is the connection between an application and a Model Context Protocol (MCP) server. It requires proper resource cleanup once the application is done with it. For this reason, the Claude Academy course "Building with the Claude API" wraps the session in a custom MCP Client class, which takes care of all of the cleanup automatically.